The JFrog plugin for Claude Code can orchestrate multi-step workflows from a single prompt. Its listing gives this example: "Show me available repositories, download package-name from repo-name, and check it for vulnerabilities." Here package-name and repo-name are placeholders, and the one request covers three steps: listing repositories, downloading a package and running a vulnerability check.